**My app just displays Claude's final replies. Should I be configuring thinking at all?**

Probably not. Thinking is the reasoning Claude does ahead of its answer, and the default behavior on Claude Platform has two parts: Claude thinks when a request calls for it, and the response omits the text of that thinking.

That default suits an app like yours under two conditions. First, you show users only the answers, so you have no use for the reasoning text. Second, you're satisfied with both the quality of those answers and what they cost. If all of that holds, leave the thinking settings as they are. Revisit them if answers turn out too shallow or the spend on reasoning is more than you want.